Customer-owned storage ties a bucket to one Anthropic organization. When a company attaches its bucket while creating an Enterprise Frontier Safeguards (EFS) workspace on Claude Platform, every other Anthropic organization is shut out from using that bucket for customer-owned storage. This matters because a company offering EFS keeps its customers' traffic and its internal use of Claude in separate organizations, and the second organization can't reuse the attached bucket for this purpose.